**Per-model-call and per-tool-call records**

Per-model-call and per-tool-call records are the level of detail that an eval of a Claude agent should keep. Tokens, cost and timing are logged for each call to the model and for each call to a tool, in addition to any total for the episode, meaning the whole run of one task. Episode totals alone are insufficient, since they make a slow tool look exactly like a slow model.